To keep its logs tidy, a warehouse inventory bot rewrites each reply from Claude into its own format and rebuilds the message later. Since that change, every stock lookup through the Claude API ends in a 400 `invalid_request_error` saying that `thinking` or `redacted_thinking` blocks in the latest assistant message cannot be modified.

The fix has two steps, in this order. First, send the entire assistant message back unchanged, including its thinking blocks and the `tool_use` block, which is Claude's request to run the stock lookup. Then append the `tool_result`, the block that holds what the lookup returned, in a user message.

This works because the error is raised when an application alters the thinking blocks before returning them after a tool call. The bot can still write a reformatted copy to its logs, provided the next request uses the original message.